# Timeline of the quick-draft path in k12-lesson-differentiation

Anthropic's `k12-lesson-differentiation` skill (anthropics/k12-teacher-skills on GitHub) lets a teacher preview a tiered lesson before documents are built. The skill lays out this order of events for Claude.

1. **The offer.** Step 4's question goes out before Step 2, as a separate question beside anything else being asked (state, lesson, learner needs), or alone if nothing else is needed: "Should I build a full classroom-ready set (teacher plan + three tier documents, as editable, printable documents), or do you want to see a quick draft first?" The options are **Go ahead and build it** and **Quick draft first**.
2. **The reply.** The full set is the default. Only a reply that selects or asks for the draft gets one; any other reply runs Steps 2–3 and goes straight to Step 5, the output step.
3. **The groundwork.** On a yes, Claude runs Step 2 in full, with every Learning Commons Knowledge Graph call, and then Step 3's differentiation rules. Sketching a draft without that grounding is a critical failure.
4. **The draft.** It is chat text only and has four parts: a line reading back the lesson, standard and grade; 2–3 bullets for each tier (below / at / above) on what changes and why; each tier's actual tasks at a glance; and a line on what all tiers share, with the regroup rule. Phases, tasks, tiers and sections carry the names the plan will use.
5. **Revision.** Claude asks what's next in plain chat, since a typed reply can carry the changes and a picked option cannot. Requested changes are applied and the draft is shown again.
6. **The build.** Step 5 produces the documents in the turn the teacher approves.